After a morning of abandoned experiments on a charting script, data analyst Ngozi wants a blank slate. Claude keeps referring to approaches she has already thrown out, and she wants all of that history gone. A shortened version of it would not help her.

The Claude Code command for a full reset is:

```
/clear
```

It removes everything from the context, which is Claude's working memory of messages, files read, commands run and tool results. The session starts from scratch with no memory of the previous one.

This differs from `/compact`, which summarizes the conversation and keeps a memory of earlier work. Since `/clear` retains nothing from the conversation, Ngozi should first put anything Claude needs to remember across sessions into her CLAUDE.md file. Then she can describe the charting task fresh.